**The `mcp-proxy` and `cloudflared` images and their inputs**

`us-docker.pkg.dev/anthropic-public-registry/images/mcp-proxy` and `cloudflare/cloudflared` are the images in the reference compose file for MCP tunnels on Claude Platform (research preview), each pinned by SHA-256 digest. `cloudflared` gets `TUNNEL_TOKEN` from its environment. `mcp-proxy` gets two read-only mounts, shown here with the restrictions that both services share:

```yaml
volumes:
  - ./config/mcp-proxy.yaml:/etc/mcp-gateway/config.yaml:ro
  - ./data:/data:ro
user: "65532:65532"
read_only: true
security_opt:
  - no-new-privileges:true
cap_drop:
  - ALL
```

Adapting this reference to your organization's security requirements is your responsibility.